**Q: What's the syntax for env vars in Claude Code's `.mcp.json`? Any way to give a fallback?**

There are two forms for MCP (Model Context Protocol) server entries, and the second carries a fallback:

* `${VAR}` is replaced by the value of the environment variable `VAR`.
* `${VAR:-default}` is replaced by the value of `VAR` when it is set, and by `default` when it is unset.

For instance, `${API_BASE_URL:-https://api.example.com}` gives `https://api.example.com` on a machine where `API_BASE_URL` was never defined. An empty string counts as set, so it does not trigger the fallback. Claude Code also ignores the fallback on protected credential names, such as `ANTHROPIC_AUTH_TOKEN`, in a remote server's `url` and `headers`.